**Q: Is the model in Claude Code fixed, or can it be configured?**

It can be configured: Claude Code supports model configuration. Claude Code is the product for using Claude in your terminal to write, review, and ship code, and the model is the version of Claude that does that work. If you had assumed there was nothing to adjust on that front, "model configuration" is the phrase to search for. The Claude Help Center has an article on the subject, named "Claude Code model configuration," in its Claude Code collection.